The **LSP plugin recommendation** dialog, Claude Code's offer to install a code intelligence plugin for a language server, doesn't wait indefinitely. If you choose no option, Claude Code closes it after 30 seconds and records it as ignored. That count carries over from one session to the next. Five ignored dialogs make Claude Code stop recommending plugins, with the same result as choosing **Disable all LSP recommendations**.